**PHP and C# shop here. Is the automatic tool loop for Claude a Python-only thing?**

It isn't. That feature is the tool runner, which calls the Claude API, runs your tools and feeds results back without a hand-written loop. In PHP you call `$client->beta->messages->toolRunner()`, and in C# it is `client.Beta.Messages.ToolRunner()`.

The other SDKs spell it their own way. TypeScript uses `client.beta.messages.toolRunner()`. Java uses method calls at each step, `client.beta().messages().toolRunner()`. Go adds a `New` prefix, giving `client.Beta.Messages.NewToolRunner()`. Python's version is `client.beta.messages.tool_runner()`.

In all six languages the method hangs off the beta part of the client, so look there and not on the regular messages object.